**Q: Claude Code showed my prompt back to me for review instead of sending it right away. I hadn't typed anything strange, just some text copied from elsewhere. What happened?**

Your prompt may have held characters you couldn't see. Claude Code 2.1.277 (September 18, 2026) improved prompt handling for invisible Unicode formatting and tag characters. When a prompt contains them, Claude Code removes them and shows the cleaned prompt for review before it is sent.

The text you were shown in that case is the version with those invisible characters already taken out. Read it over to confirm it says what you meant before it goes to Claude.